**Once a component is rendered in the chat of the claude-agent-sdk-demos email agent, what keeps track of it and cleans it up?**

That work belongs to `ComponentManager`, a TypeScript class in the UI State and Components Specification for the email agent in `anthropics/claude-agent-sdk-demos`. A single render of a component is called an instance, and four methods deal with instances. `registerInstance(instance)` registers one in chat. `getComponentData(instanceId)` returns its data, meaning the UI state plus the config. `handleLifecycleEvent(event)` processes component lifecycle events. Cleanup falls to `pruneOldInstances()`, which prunes old instances.

```typescript
class ComponentManager {
  // ...template loading methods
  registerInstance(instance: ComponentInstance): void;
  getComponentData(instanceId: string): Promise<ComponentData>;
  handleLifecycleEvent(event: LifecycleEvent): Promise<void>;
  pruneOldInstances(): void;
}
```